Every morning, Hana, a game developer working on a puzzle title, opens a text file of project notes and pastes it into a fresh AI chat. The notes explain how her project is organized and how she likes code written. On days when she forgets to paste them, the suggestions ignore her conventions.

Claude Code removes this ritual through CLAUDE.md, a special file that holds important details about a project. The file is automatically included as context in all future conversations, so Claude remembers those details without Hana supplying them each time. She can create it by running the `/init` command, which has Claude scan the codebase and summarize what it learns into CLAUDE.md. To carry over anything extra from her old notes, she can ask Claude to add it to CLAUDE.md, and it then reaches later conversations as well.